**I thought the DataCamp plugin only let Claude read custom tracks. Can't it build or change them?**

Reading is only part of it. The DataCamp plugin's tool list in the Claude marketplace has six tools with "custom track" in their names, and four of them make changes. Those four are `create_custom_track`, `edit_custom_track`, `archive_custom_track` and `create_custom_track_external_resource`, the last of which creates an external resource for a custom track. The other two retrieve information: `get_custom_track` fetches a track, and `get_custom_track_enrollees` fetches the people enrolled in it.